The `/v0.1/servers` endpoint of the MCP Registry API accepts a `search` query parameter, which can be used to confirm that a Model Context Protocol (MCP) server has been published. Set the parameter to the server's name and send the request to `https://registry.modelcontextprotocol.io`. For a server named `io.github.my-username/weather`, the call is:

```bash
curl "https://registry.modelcontextprotocol.io/v0.1/servers?search=io.github.my-username/weather"
```

The Registry is in preview, which means breaking changes or data resets may occur before general availability.